The Checkly plugin in the Claude marketplace includes two skills. The first, `checkly`, shares its name with the plugin and handles monitoring checks through the Checkly CLI, a command-line interface. The second, `playwright-best-practices-for-agents`, covers best practices for Playwright tests in TypeScript/JavaScript. Both appear under the "What's included" heading of the plugin's listing.